**`memories.retrieve()` in Claude Managed Agents**

`client.beta.memory_stores.memories.retrieve()` is the Python SDK method that fetches one memory from a Claude Managed Agents memory store, a beta feature that carries agent information across sessions. It maps to `GET /v1/memory_stores/{memory_store_id}/memories/{memory_id}`. Pass the memory ID as the first argument and the store ID as `memory_store_id`. The response includes the full text in `.content`, and that text is always the memory's latest version.

```python
# mem is an existing memory, store is its memory store
retrieved = client.beta.memory_stores.memories.retrieve(
    mem.id,
    memory_store_id=store.id,
)
print(retrieved.content)
```